**When the preview deployment can't find `dist/`**

An app whose build output goes somewhere other than `dist/` needs a workflow edit before its preview can be found and deployed, because the search through workspace subdirectories looks for that directory name. The remedy is to change the find pattern to fit the app's actual output directory. That pattern is in `.github/workflows/deploy-preview.yml`, the deploy-preview workflow of `anthropics/riv2025-long-horizon-coding-agent-demo`, an unmaintained repository built for the AWS re:Invent 2025 demo.